A birdwatching app has a Claude agent that looks up species details online. The developer added a paragraph to the prompt asking it to stick to a few ornithology sites and avoid one forum, and he would prefer a real setting.

Claude Managed Agents restricts web search and web fetch with `allowed_domains` and `blocked_domains`. The first fits a goal like staying on the ornithology sites, and the second fits a goal like keeping one forum out. These fields have rules and can produce validation errors, so his code should be ready to handle them.

They are not the only controls in play. `allowed_hosts` also applies within a session, and so do the web settings that the organization has in the Console. If a site is unexpectedly unreachable, those two are worth checking.